The Zoom plugin's rate-limits reference, in Anthropic's knowledge-work-plugins repository, covers two user-level Zoom API failures among its common gotchas. When meeting creation fails at 100/day, the cause is a per-user limit, and the fix is to use a different host. When concurrent DELETE errors appear, the fix is to serialize DELETE operations on the same user, running them one after another.